**I'm no admin, just someone with a few mods installed in Claude Code. Can I pick which one runs first?**

You can in some setups. Mods are plugins that run code inside Claude Code, and the `prependPlugins` and `appendPlugins` keys control their order. You may set them in `~/.claude/settings.json` to order your own mods when two conditions both hold: the machine has no managed settings and no `managed-mcp.json` file, and the session's credential isn't a Team or Enterprise `/login`. If either condition fails, Claude Code ignores both keys in user settings.

Your list has no effect on the built-in guard, the policy mod that Claude Code loads ahead of user-installed mods. A user's list neither adds it nor removes it.